# Decision guide: CLAUDE.md, skills, or subagents for a Claude Agent SDK agent

These four questions sort most instruction and delegation needs for an agent built with the Claude Agent SDK. Option names are given in their TypeScript form. Python spells `settingSources` as `setting_sources` and `allowedTools` as `allowed_tools`.

**Must the agent follow this every time?** Put it in CLAUDE.md, the project instructions file. Project conventions belong there, and `settingSources: ["project"]` loads the file automatically.

**Is it reference material that matters only sometimes?** Make it a skill, a markdown file of specialized knowledge. The agent receives skill descriptions at startup and loads the full content when relevant. Configuration takes `settingSources` plus the `skills` option.

**Is it a repeatable procedure, like a deploy, review, or release?** Use a user-invocable skill. The SDK surface matches that of reference skills: `settingSources` together with `skills`.

**Should the work happen apart from the main conversation?** Delegate it to a subagent, which takes an isolated subtask such as research or review into a fresh context. Subagents need the `agents` parameter plus `allowedTools: ["Agent"]`.

This TypeScript call covers the first three answers:

```typescript
import { query } from "@anthropic-ai/claude-agent-sdk";

for await (const message of query({
  prompt: "Review this PR using our code review checklist",
  options: {
    settingSources: ["user", "project"],
    skills: "all",
    allowedTools: ["Read", "Grep", "Glob"]
  }
})) {
  if (message.type === "result" && message.subtype === "success") {
    console.log(message.result);
  }
}
```

Each answer has a cost, because every feature enabled adds to the agent's context window. The `skills` option also accepts a list of skill names, or `[]` to disable all, for control over which skills the main agent can invoke.